Hana is a data analyst whose office workstation stays on all week. She wants Claude to summarize the reports saved in a folder on that machine each morning, and she does not want to leave a session open for it.

Claude Code Desktop scheduled tasks suit her. They run on her machine and can access local files, they need no open session, and they persist across restarts. The machine has to be on for a task to run, which her workstation is.

For MCP servers, a Desktop task uses config files and connectors. Permission prompts are configurable per task, so Hana can set them for this summary job separately. If she later wants a tighter schedule, the minimum interval is 1 minute when Claude sets it and 1 hour in the forms.